**I count twelve models with classifier refusals on the Claude API and eleven on bedrock-runtime. Which one dropped out?**

Claude Mythos 5 is the missing model. Amazon Bedrock (bedrock-runtime) lists the other eleven models from the Claude API's Messages API list. Classifier refusals are responses in which a safety classifier declined the request and `stop_reason` is `refusal`. For Claude Mythos 5, the cloud platforms that do list them are Amazon Bedrock, Claude Models on Google Cloud and Microsoft Foundry (hosted on Anthropic). It is also missing from Claude Platform on AWS and Microsoft Foundry (hosted on Azure), which list no Claude Mythos model at all.